**What does deletion_protection ask of me when I really want a resource gone?**

*Beginner question. One of my Anthropic resources has `deletion_protection = true`, and I need to get rid of it or maybe recreate it. What are the steps?*

With the Anthropic Terraform provider, switching the protection off is a separate step with its own apply:

1. Set `deletion_protection = false`, and apply that change with nothing else in it.
2. Destroy or replace the resource.
3. If you replaced it, set `deletion_protection = true` again, and apply.

Step 1 can't be folded into step 2, because turning protection off needs an apply of its own. Step 3 is for replacements, where a new resource exists and should be protected again.